**How adverse events are found and how long they are followed**

"Have you had any health problems since your last visit?" is the question an investigator uses to elicit adverse events. Other routes are assessment at every visit on the Schedule of Activities, continuous reporting by participants between visits, and symptoms that participants volunteer. Once found, an event is tracked until it resolves, stabilizes or is judged unlikely to resolve, and serious ones until they resolve or stabilize. For events still ongoing when the study completes, tracking continues to resolution or for a minimum of 30 days after the last dose. Anthropic's clinical trial protocol skill places these rules in Section 8.3.4.